**Q: I ran Cell Ranger on a CITE-seq experiment and have `filtered_feature_bc_matrix.h5`. How do I get separate RNA and antibody objects out of it before running totalVI?**

Read the file with `gex_only=False`, then split the features on the `feature_types` column of `var`. Features labeled `'Antibody Capture'` are the proteins, and those labeled `'Gene Expression'` are the RNA. The totalVI reference in the scvi-tools skill of Anthropic's Bio-Research plugin loads 10x Genomics Cell Ranger output this way, with scanpy imported as `sc`:

```python
adata_rna = sc.read_10x_h5("filtered_feature_bc_matrix.h5", gex_only=False)

adata_protein = adata_rna[:, adata_rna.var['feature_types'] == 'Antibody Capture'].copy()
adata_rna = adata_rna[:, adata_rna.var['feature_types'] == 'Gene Expression'].copy()
```

The protein subset is taken first, since the last line overwrites `adata_rna` with only the gene expression features. The reference then prints both shapes.